**Planning's done. What's the first-quarter routine in the bio-research plugin's Skill 9?**

Skill 9, the Meta-Framework of the scientific-problem-selection skill in Anthropic's bio-research plugin, gives four steps for the first quarter. You begin executing the project with living documents, which are the planning outputs you keep using and revising as the work proceeds. You update the decision tree (from Skill 5) every month. You review the risk assessment (from Skill 2) every quarter. And you log adversities, meaning the setbacks the project hits, together with how you responded to each. The two recurring tasks run on different schedules, so the decision tree is revised more often than the risk assessment.